**Q: I'm new to Zoom OAuth. What's the difference between `webinar:read` and `webinar:read:admin`? Does the admin one unlock more endpoints?**

A: No, the admin form lists no extra endpoints. An OAuth scope is a named permission that an app is granted, and Zoom associates each classic scope with a set of APIs. The classic OAuth scopes reference in the oauth skill of the partner-built Zoom plugin, in Anthropic's knowledge-work-plugins repository, gives both scopes the same 19 associated APIs. They differ in whose webinars they describe: `webinar:read` is "View your webinars", while `webinar:read:admin` is "View all user Webinars". List webinars, Get a webinar and List panelists, for example, appear under both.